A sommelier app on Claude Fable 5.1 chats lightly about grapes at `low` effort. When a guest asks for pairings across a seven-course menu, the code sets the request's top-level effort to `high`. The answers often come back much like the earlier ones.

On Claude Fable 5.1, a top-level effort change in mid-conversation steers the model less reliably. Its earlier replies were written at the previous level, and it tends to stay consistent with them. The top-level change can also invalidate all or part of the prompt cache.

Per-message effort, a beta feature of the Claude API that supports `claude-fable-5-1`, is the better tool. Leave the top-level value at `low`, send the `mid-conversation-output-config-2026-07-01` beta header, and add this directly after the guest's menu question so that the reply to it uses the new level:

```json
{"role": "system", "content": [], "output_config": {"effort": "high"}}
```